Daniel is a contractor with two jobs on his desk. A physiotherapy practice wants remote video appointments, and a coaching business wants its session recordings to land in its S3 storage without anyone moving files by hand.

Zoom's Video SDK samples address both. `VideoSDK-Web-Telehealth` is a telehealth starter kit, which gives Daniel a starting point for the practice's appointments: https://github.com/zoom/VideoSDK-Web-Telehealth. For the coaching business, `videosdk-s3-cloud-recordings` automatically uploads recordings to S3: https://github.com/zoom/videosdk-s3-cloud-recordings.

These are official Zoom repositories. They are listed under Video SDK in `community-repos.md`, the curated reference file in the Zoom plugin for Claude, which is published in Anthropic's `knowledge-work-plugins` GitHub repository.